**"Check each of these twelve suppliers, then give me an overview"**

Twelve lookups that do not depend on one another, followed by a summary, make a poor fit for a single agent working through them in one long loop. So does a batch of files or records, and so does one task whose reading would use up the agent's context. For jobs of these shapes, Claude Managed Agents (beta) offers the multiagent session, in which a coordinator agent hands the pieces to subagents.